**Is Managed Agents limited to Opus, or can I point an agent at a Haiku or Sonnet model?**

It isn't limited to Opus. Claude Managed Agents (beta) supports twenty models across five families:

- **Fable:** `claude-fable-5-2`, `claude-fable-5-1`, `claude-fable-5`
- **Mythos:** `claude-mythos-5-2`, `claude-mythos-5-1`, `claude-mythos-5`, `claude-mythos-preview`
- **Opus:** `claude-opus-5-6`, `claude-opus-5-5`, `claude-opus-5`, `claude-opus-4-8`, `claude-opus-4-7`, `claude-opus-4-6`, `claude-opus-4-5-20251101`
- **Sonnet:** `claude-sonnet-5-6`, `claude-sonnet-5-5`, `claude-sonnet-5`, `claude-sonnet-4-6`
- **Haiku:** `claude-haiku-5-5`, `claude-haiku-4-5-20251001`

Copy the IDs exactly. Two of them, the Opus 4.5 and Haiku 4.5 entries, end in a date suffix, and the others do not.